Booking month-end accruals for accounts payable (AP), payroll or prepaid items, recording depreciation or amortization, and posting revenue recognition fall to the `journal-entry` skill of the Finance plugin for Claude, which supplies debits, credits and supporting detail. Entries that need supporting documentation for month-end close, such as accruals, prepaid amortization, fixed asset depreciation and payroll, are prepared by a second skill in the same plugin, `journal-entry-prep`.